**Q: When the Claude Security GitHub Action drafts patches, which findings does it pick, and what commit are the patches based on?**

Once patch suggestion is allowed, the plugin's ci-review skill runs the suggest-patches recipe only if at least one finding without `older_than_the_change` survived. The usual selection is `all`. The exception is a `change_scan_effort` of `high` in the probe file, `.git/claude-security-probe.json`. At that effort `all` would also take older flaws, so the skill lists the ids of the findings that lack `older_than_the_change`, as in `F1,F3`.

The patch base is the full commit id that the scan stamped, which is `revision.commit` in the stamp. An unclean working tree does not block the step, and the recipe runs there too.